The same agent test passes on one build machine and fails on another. Platform administrator Oskar traces the difference to a leftover `.claude/settings.local.json` on the second machine, and he wonders where else this could happen: the deployed app, or the service that several customer teams share.

By default, the Claude Agent SDK loads user, project, and local filesystem settings. Isolation switches that loading off: pass `settingSources: []` to `query()` in TypeScript, or `setting_sources=[]` in Python. It is especially important for CI/CD pipelines, deployed applications, test environments, and multi-tenant systems, where local customizations should not leak in.

Oskar asks the teams to set the empty list in all four kinds of environment, with two cautions. Python services must run an SDK version later than 0.1.59, because that version and earlier ones treated the empty list as if the option were omitted. Also, some inputs are read even with an empty list.